**Q: I thought MCP always meant launching a separate server process. Do I need to run one so Claude can use my custom tools in the Claude Agent SDK?**

Not for custom tools. The SDK's MCP server runs in-process, inside your application, rather than as a separate process. Registration takes two steps. First wrap your tools with `create_sdk_mcp_server` in Python or `createSdkMcpServer` in TypeScript. Then pass the server to `mcpServers` in `query()`. In this TypeScript snippet, `getTemperature` is a tool already defined with `tool()`:

```typescript
import { query, createSdkMcpServer } from "@anthropic-ai/claude-agent-sdk";

const weatherServer = createSdkMcpServer({
  name: "weather",
  version: "1.0.0",
  tools: [getTemperature]
});

for await (const message of query({
  prompt: "What's the temperature in San Francisco?",
  options: {
    mcpServers: { weather: weatherServer },
    allowedTools: ["mcp__weather__get_temperature"]
  }
})) {
  console.log(message);
}
```

Python spells the option `mcp_servers` on `ClaudeAgentOptions`.